**A colleague told me that DPoP always has to be switched off for Okta to work with the Claude API. Is that a hard rule for production?**

That overstates it. Demonstrating Proof of Possession (DPoP) is a requirement that can be set on an Okta application. Anthropic's example Workload Identity Federation setup, in which a service app requests a token with `client_credentials`, might need that requirement disabled on the application. The caveat is a "might", and it is attached to the example.

Production is a separate decision: the setup that you ship must still meet your organization's security requirements. The example is one way among several to configure and authenticate to Okta, so check any DPoP change against your company's guidance before carrying it over.